With a weekend to build a demo, a Python developer wants an agent that checks in club members on a gym's web dashboard. The first sketch is a long dispatcher that maps every click, page load, and screen capture Claude requests onto browser commands by hand.

There is a recommended shortcut for the browser use tool on Claude Platform, the toolset that lets Claude navigate, read, and interact with webpages in a browser the application runs. The Claude Python and TypeScript SDKs both include a browser toolset class, which is in beta. Anthropic suggests starting from that class or from a partner's integration.

Writing the dispatcher remains a valid option. A developer who handles the calls directly adds `browser_toolset_20260801` to `tools`, runs each `tool_use` block in their own browser, and returns a `tool_result` for each. For a quick gym demo, the beta SDK class is the suggested place to begin.